Testing a file's path against a regular expression takes three keys in a hookify condition: `field: file_path` picks the path, `operator: regex_match` picks regex matching, and `pattern` holds the expression. Hookify is a plugin in the GitHub repository anthropics/claude-plugins-official that builds hooks from markdown rule files. One of its examples uses these keys in its only list item under `conditions`:

```yaml
  - field: file_path
    operator: regex_match
    pattern: \.env$|\.env\.|credentials|secrets
```

That single condition belongs to the example rule called `warn-sensitive-files`.